A Business Associate Agreement (BAA) with Anthropic leaves Enterprise Frontier Safeguards (EFS) outside its coverage. EFS, in beta, is not a HIPAA-eligible service, so protected health information (PHI) must not be sent to any workspace that uses it. The limit also shapes who gets access: on Claude Platform, accepting the terms gives EFS access only to organizations that don't process PHI, and holding a BAA makes no difference to that.